**Q: Moved our connector to a new server address in Claude for Government, and the form wants the headers again. I'd already entered them. Why?**

That's expected for this kind of connector. Release 2026.12.02.1 changed the **Connectors** card to ask for the headers again when an administrator changes the server URL of a connector that uses **Header (shared secret)**. Two conditions set it off together: the connector uses that option, and the field you edited is its server URL. Have the header values at hand before you start such an edit, because you'll need to enter them again for the new address.